To save typing, an engineer on a museum audio-guide project wants to allow `*.example.com` for her agents' outbound traffic. The agents pull narration scripts from one subdomain and sound files from another.

Her project uses self-hosted Claude Managed Agents with the egress gateway, the proxy through which sandboxes reach the internet. The gateway connects only to hosts in the server's `egress.allowed_hostnames` setting, and that setting takes exact public hostnames with no wildcards. She writes out each subdomain, as in this part of `cma-server-values.yaml` on Kubernetes:

```yaml
server:
  config:
    egress:
      allowed_hostnames:
        - scripts.example.com
        - audio.example.com
```

The list must also include every host that the agents' commands download from. If an agent installs an audio library during a session, the hosts serving that download belong on the list too.